**Q: How can the Blast Radius mod wait around for me to click a button? I'd expect a Claude Code hook to time out.**

There is a limit, and the mod works within it. According to the Blast Radius README, a hook in a Claude Code mod has a 10-second budget for its own code, which is far too short to wait for a person. Time spent inside a `$` call, such as `$.process.run`, doesn't count toward that budget.

Blast Radius therefore holds the risky command with a loop that waits on this call:

```js
$.process.run(["sleep", "0.25"])
```

The loop continues until the `onPress` handler of a button, Proceed or Cancel, sets the decision.